**I'm new to Claude and mostly need short summaries and some data sorted. What's Haiku 5.5 good for, and where does it stop being the right pick?**

Claude Haiku 5.5 fits that kind of work. Anthropic described it in November 2026 as its fastest and least expensive model, built for quick lookups and high-volume jobs like writing summaries and sorting data. It is also the first Haiku model with effort controls, a setting that lets you ask for a more careful pass before switching to a larger model. As for the limit, Anthropic says Haiku 5.5 is best suited to short, narrowly scoped tasks. Once the job turns into longer analysis, Anthropic's advice is to switch to Claude Opus 5.5.